**What happens to my background sessions when Claude Code auto-updates? Do I need to restart anything by hand?**

The supervisor handles the switch itself. That's the background service that runs the sessions listed in agent view (research preview). After an auto-update, it restarts onto the new version and moves idle sessions over in the background.

That automatic move is for idle sessions. If you want to move running sessions onto the updated Claude Code binary yourself, restart them from the shell:

```bash
claude respawn --all
```

For a single session, `claude respawn <id>` does the same, and a session with a saved conversation resumes it.